**A pairing conversation: pointing a Claude Managed Agents GitHub agent at another repository (Python SDK)**

**Ines:** Our agent works on one repository, and I need it on a different one. Do I edit the agent definition?

**Tom:** No. `client.beta.agents.create` sets the model, the MCP server declaration and the tools. The repository is a session setting, along with the environment and the vault IDs. Repositories stay attached for a session's lifetime, so you create a new session with the other URL:

```python
session = client.beta.sessions.create(
    agent=agent.id,
    environment_id=env_id,
    vault_ids=[vault_id],
    resources=[{
        "type": "github_repository",
        "url": "https://github.com/owner/repo",
        "authorization_token": os.environ["GITHUB_TOKEN"],
        "checkout": {"type": "branch", "name": "main"},
    }],
)
```

**Ines:** Where does `agent.id` come from?

**Tom:** From the object returned by `client.beta.agents.create(name="GitHub Agent", model="claude-opus-5-6", mcp_servers=[...], tools=[...])`. Its tools look like this:

```python
tools=[
    {
        "type": "agent_toolset_20260401",
        "default_config": {"enabled": True, "permission_policy": {"type": "auto"}},
        "configs": [
            {"name": "web_fetch", "enabled": False},
            {"name": "web_search", "enabled": False},
        ],
    },
    {"type": "mcp_toolset", "mcp_server_name": "github"},
]
```

**Ines:** Why are there two entries?

**Tom:** The first is the built-in toolset. The second belongs to the GitHub MCP server, which appears in `tools` in addition to `mcp_servers`. The value `"github"` is the `name` the server received in its declaration.

**Ines:** And `default_config` against `configs`?

**Tom:** `default_config` sets behavior for the whole toolset, here enabled with the `auto` permission policy. `configs` lists individual tools by name, and ours turns off `web_fetch` and `web_search`. Those are tool settings, so they live on the agent.